A backend developer at a recruiting agency is building a note-taking bot that has to enter Zoom calls outside her own company. She knows it needs a particular token for that and wants the exact request.

That token is the OBF token, which the "Transcription Bot (Linux)" guide in the partner-built Zoom plugin for Claude uses for joining external meetings. The guide obtains it through the Zoom REST API:

```bash
curl -X POST "https://api.zoom.us/v2/users/{userId}/token?type=obf&ttl=7200" \
  -H "Authorization: Bearer YOUR_ACCESS_TOKEN"
```

The request is a POST to the user's token endpoint, with `{userId}` filled in. The query string carries `type=obf` and `ttl=7200`, and the access token travels in an `Authorization: Bearer` header. The OBF token she gets is later passed to the Meeting SDK as `app_privilege_token` when the bot joins. It is separate from the JWT token that authenticates the SDK.